Safe-to-retry failures in an asynchronous Claude API batch are identified by elimination. Rule out validation errors, which need the request corrected, and what remains is handled as a server error that can be retried. In Message Batches API terms, that means an `"errored"` result whose error type is not `"invalid_request_error"`. This Anthropic Python SDK snippet gathers their identifiers:

```python
retry_ids = []
for result in client.messages.batches.results(message_batch.id):
    if result.result.type == "errored":
        if result.result.error.error.type != "invalid_request_error":
            retry_ids.append(result.custom_id)
```